# Worked example: deploying a fork and following its first build

Consider an engineer who forks `anthropics/riv2025-long-horizon-coding-agent-demo`, Anthropic's archived demo of an agent that turns GitHub issues into full-stack applications on AWS Bedrock AgentCore, and who follows the guidance in its `LEARNINGS.md`.

She starts by editing `infrastructure/lib/claude-code-stack.ts`, the CDK definition of the infrastructure, to adopt the Bedrock permission statement that the document proposes. It allows two invoke actions across four resource patterns:

```typescript
new iam.PolicyStatement({
  effect: iam.Effect.ALLOW,
  actions: ['bedrock:InvokeModel', 'bedrock:InvokeModelWithResponseStream'],
  resources: [
    `arn:aws:bedrock:*::foundation-model/us.anthropic.*`,
    `arn:aws:bedrock:*::foundation-model/anthropic.*`,
    `arn:aws:bedrock:*:${this.account}:inference-profile/*`,
    `arn:aws:bedrock:*::foundation-model/*`,
  ],
})
```

Next she deploys in the two passes the checklist prescribes, creating the AgentCore execution role by hand, with a Bedrock trust policy, between them:

```bash
make deploy-infra AGENTCORE_ROLE_NAME=""
# create the AgentCore execution role manually
make deploy-infra
```

With the rest of the checklist complete and a build under way, she opens CloudWatch and finds a stream named `otel-rt-logs` with nothing in it. `LEARNINGS.md` recorded this outcome. The stream's existence confirms that the ADOT sidecar, the OpenTelemetry component beside the container, initialized. Even so, Python `logger.info()` output from inside the container may not appear, and that held after the `-DEFAULT` log group suffix and the IAM permissions had been fixed.

She therefore turns to the GitHub issue that triggered the build. The container writes comments there by calling the API directly, and `LEARNINGS.md` identifies those comments as the most reliable way to observe the agent until log delivery is repaired.